To try an unlisted Claude model in her morning news digest app, a developer starts writing a helper that inspects the model's name and infers which settings it probably supports.

Claude for Foundation Models, the beta Swift package for Apple's OS 27 betas, deliberately has no such guessing shorthand. The package chooses request fields from a model's declared capabilities, and sending a field the model rejects is a hard error. For an ID that isn't compiled in as a constant, she states what the model accepts with `ClaudeModel(id:capabilities:)` and passes the result as `name:`.

```swift
let model = ClaudeModel(
  id: "claude-experimental-x",
  capabilities: .init(samplingParams: false, effortLevels: [.low, .high])
)
ClaudeLanguageModel(name: model, auth: auth)
```

This example declares no sampling parameters and only the `low` and `high` effort levels. New models ship as new constants in package releases, so it is worth checking `ClaudeModel` in Xcode first.